**Download Eligibility List on Google Cloud (Anthropic managed)**

Download Eligibility List on Google Cloud (Anthropic managed) goes through `claude.googleapis.com`, under the project's `locations/global/claudeOrganization/invoke` path. It returns the file of the eligibility list version whose ID is in `$ELIGIBILITY_LIST_ID`. The bearer token comes from gcloud application-default credentials. The endpoint is in beta, and only platforms that Anthropic has approved for this can call it.

```bash
curl https://claude.googleapis.com/v1/projects/$ANTHROPIC_GOOGLE_CLOUD_PROJECT/locations/global/claudeOrganization/invoke/v1/user_profiles/eligibility_lists/$ELIGIBILITY_LIST_ID/content \
    -H 'anthropic-version: 2026-10-21' \
    -H 'anthropic-beta: platform-efs-attestation-2026-11-05' \
    -H "Authorization: Bearer $(gcloud auth application-default print-access-token)"
```